Asking an agent a question and handling its messages one at a time takes three steps in the Python Claude Agent SDK, as the Claude Cookbook's chief of staff tutorial of September 12, 2025 shows: open a client with `async with`, await the query, then loop with `async for`. The loop iterates over `receive_response()`, and the object opened in step one is `ClaudeSDKClient`.

```python
from claude_agent_sdk import ClaudeAgentOptions, ClaudeSDKClient

messages = []
async with ClaudeSDKClient(
    options=ClaudeAgentOptions(
        model="claude-opus-5-5",
        cwd="chief_of_staff_agent",
        setting_sources=["project"],
    )
) as agent:
    await agent.query("What's our current runway?")
    async for msg in agent.receive_response():
        messages.append(msg)
```